**One member, at most one Claude Code configuration**

Suppose a developer on an Enterprise plan belongs to two groups that each have their own Claude Code server-managed settings. The developer gets only the higher-ranked of the two, on every device they use. A colleague in no configured group, or one whose single configured group has been deleted, falls through to the fallback called the catch-all configuration, if the organization set one. This is how group configurations are assigned in group-based mode, which organizations with HIPAA enabled can't use yet.